**What does an on-demand compaction response contain, and may I edit it?**

*Curious what comes back from the Claude API's compaction call. I'd love to tidy the summary wording before I reuse it, if that's allowed.*

Leave it untouched. The response to an on-demand compaction request (beta header `compact-2026-09-04`) has exactly one content block, shaped like this, with the summary shortened here:

```json
{
  "type": "compaction",
  "content": "Summary of the conversation: ...",
  "signature": "EuYBCkQY..."
}
```

The `type` is `"compaction"`. The `content` field is the summary in plain text, so you can read it. The `signature` field accompanies that text. Whenever you include the block in future requests, send it in precisely the form the API returned, signature included.